Permanent is the word for one optional choice on the way to a workspace with Enterprise Frontier Safeguards, in beta on Claude Models on Google Cloud (Anthropic managed): attaching your own key. Because it can't be undone, the moment to study the limitations of customer-managed keys is before you save or create the workspace. The choice comes up while the feature is being turned on, in the Claude Console setting labeled **Encryption key**.